Billing permissions on Claude Team and Enterprise plans belong to the two ownership roles. Owners and the Primary Owner can view invoices, pay them, and add or modify billing methods. Users and Admins have none of these permissions. Provisioning new seats is narrower still, as the Primary Owner alone can do it and Owners cannot.